Not every group in a Claude Enterprise (claude.ai) organization can be edited through the Admin API. Groups that arrived from the company's identity provider are read-only, while groups made by hand at `https://claude.ai/admin-settings` or created with an API call accept all group operations. An admin tool can tell the two kinds apart with one field on the group object, `source_type`. It holds `"scim"` for the provider-provisioned, read-only kind and `"direct"` for the kind that the enterprise created and can fully manage.